Cox Communications' prospect-to-order agentic function, a system it was building to run the full B2B marketing lifecycle for an entire segment, was meant to set a pattern for the wider company. In a Q&A with Anthropic published June 25, 2026, Head of AI Eric Pace said, "We want the next three months to show us what the next three years could look like." Once the pattern was proven, he said, Cox would have a template to take to any department.